With an `environment_variable` credential in a Claude Managed Agents (beta) vault, the variable named by `secret_name` holds an opaque placeholder in the sandbox, and the real secret replaces it at egress. The agent never sees the value. It serves CLIs, SDKs and direct API calls that send the secret verbatim in an outbound request, so check client eligibility first. Self-hosted sandboxes are not yet supported. Python SDK:

```python
env_credential = client.beta.vaults.credentials.create(
    vault_id=vault.id,
    display_name="Notion API key for sandbox",
    auth={
        "type": "environment_variable",
        "secret_name": "NOTION_API_KEY",
        "secret_value": "ntn_your-secret-here",
        "networking": {
            "type": "limited",
            "allowed_hosts": ["api.notion.com"],
        },
        "injection_location": {"header": True},
    },
)
```